**Q: I've been pulling usage and cost numbers through the Anthropic C# SDK with the same reports for a long time, and I assumed they were still the current ones. Has anything replaced them?**

Your assumption may be out of date. Version 13.2.0 of the Anthropic C# SDK, released on 2026-10-23, added usage and cost reports by dimension. In the same change it marked the older usage and cost reports as legacy. If your integration was written before 13.2.0, it predates the reports by dimension, so check whether the calls you make are the legacy ones.

Version 13.2.0 had one other feature, separate from reporting: it added support for message threads.